Which permission mode an interactive terminal or VS Code session of Claude Code uses as its built-in start depends on the installed version and, for older releases, on the plan. On v2.1.283 or later, the built-in starting point is auto mode. On an earlier version, only Pro, Max, Ultra, and Team plans get auto mode as the built-in start. A permission mode governs what Claude does without asking, and auto mode hands that review to a classifier model.